**Porting an event query between curl, the CLI and C#**

*I have a Claude Managed Agents event listing that uses `types`, `order` and `limit`. I need the same query in curl, the CLI and our C# service. Are the names identical?*

Not quite. For listing session events in Claude Managed Agents (beta), the spellings are:

| Parameter | curl | CLI | C# and Go |
| --- | --- | --- | --- |
| `types` | `types[]` | `--type` | `Types` |
| `order` | `order` | `--order` | `Order` |
| `limit` | `limit` | `--max-items` | `Limit` |

Two CLI names are easy to get wrong: `--type` is singular, and `limit` becomes `--max-items`. The CLI flags for the newest idle event look like this:

```
--type session.status_idle --order desc --max-items 1
```